A weekly reconciliation job at a subtitle translation agency keeps failing. The agency protects its retained Claude data with its own key, and the job expects each record of an Anthropic employee reading a message to line up with one decryption entry in Cloud Audit Logs.

With customer-managed encryption keys (CMEK), the cloud KMS audit log (CloudTrail, Cloud Audit Logs, or Azure Monitor) records Anthropic's use of the key. It isn't a per-read record: keys are cached for short periods during operation, so an individual human read does not necessarily produce a distinct decryption entry.

The one-to-one check should be removed. The per-access record is Access Transparency, whose `anthropic_access` events on the Compliance API Activity Feed log each human view of covered content by Anthropic personnel. The KMS log keeps a different job, which is independently confirming key usage patterns.